**Fitting a worker into an in-house job scheduler**

A game studio has its own build farm with a home-grown scheduler. The studio wants agent sessions handled by that scheduler, and its developer finds that she needs more control than the ready-made workers give her.

With Claude Managed Agents self-hosted sandboxes (beta), the `ant` CLI and SDK workers are optional. A worker is the process that claims sessions from the queue, and she can implement her own by calling the Environments Work endpoints directly. Her worker then does what the SDK workers do.

The SDK worker source serves as her reference. In the `anthropics/anthropic-sdk-python` repository on GitHub, it is under `src/anthropic/lib/environments`. The `anthropics/anthropic-sdk-typescript` repository keeps it in `src/lib/environments`, and `anthropics/anthropic-sdk-go` has it in `lib/environments`. She can read whichever of the three languages she knows best while writing the studio's version.